`model`, when supplied in an agent update in Claude Managed Agents (beta), replaces the stored model object as a whole. Fields missing from the new object aren't kept, apart from `effort` when the model `id` stays the same. As an example, the Python update below carries no `inference_geo`, so it clears any inference geo pin the agent had.

```python
client.beta.agents.update(
    agent.id,
    model={"id": "claude-opus-5-6"},
)
```